**We're porting an internal tool that appends a row to a ledger table so our Managed Agents agent can call it. Does anything about workflow runs change how we should write it?**

Yes: make a repeated call harmless. In Claude Managed Agents (beta), a workflow run executes a program the agent wrote to coordinate many agents, each in its own session thread. One run can create more than one thread for the same piece of work, so two threads may both call your tool for the same item. A plain append would then leave two rows. Have the tool check whether a row for that item already exists and skip the write if it does. Apply the same test to every tool the run's agents call: calling it twice must be safe.